Amara, an event planner, suspects that someone else has been using her Claude account. She wants to end every login right away, but she can't get signed in herself.

Logging out of all active sessions requires signing in at claude.ai and opening Settings > Account, so that route is closed to her for now. A person who is unable to sign in to their account to log out of all sessions should contact the Support team. Amara does this by opening any Claude Help Center page and clicking the message icon in the bottom right. The Help Center article "How to get support", at https://support.claude.com/en/articles/9015913, has additional information about reaching the team.